**I swapped models partway through running a variant. Will people reading the hillclimb report notice, and can I add my own caution on top?**

Yes to both. `Variant.model` in the `hillclimb/v2` `state.json` is a string or an array of strings holding the distinct `row.model` values for that variant. When there is more than one, the report shows a "mixed" chip.

For your own caution, set `suspicious` to an object with a `note` string. The renderer then adds a WARNING badge with a tooltip to the variant:

```json
{
  "id": "v2",
  "suspicious": { "note": "Model changed mid-run; rerun before comparing." }
}
```